**Why actions on an MCP server must be tools**

*Q: Could I make "book a room" an MCP prompt? Users would pick it from the menu and the room gets booked.*

The booking itself has to be a tool. An MCP prompt is just a saved message and an MCP resource is read-only data, so neither one can change anything. Any action on your MCP server, such as booking a room, needs a tool like `book_room`. You can still give users the menu experience in Claude Code or the Claude app by adding a prompt alongside the tool. The person picks the saved booking message, and Claude then calls `find_available_rooms` and `book_room` to do the work.